Priya administers an internal assistant for a chemistry department and has to report which answers came from a substitute model rather than the one her app requested. Her script flags a response only if it finds a handover marker among the content blocks, and she doubts the totals.

Her doubt is justified. In the beta Messages API (`POST /v1/messages`), that marker is the `fallback` content block, and it appears only when a preceding model ran and declined during this turn. It is therefore the wrong test for her report. The signal that a fallback model served the response is a `fallback_message` entry in `usage.iterations`.

The fix is to have the script look through `usage.iterations` of each response and flag those with a `fallback_message` entry. The `fallback` block stays useful for locating the place in `content` where one model handed over to the next.